# Worked example: turning a cloud session into a project thread

Priya is on a Max plan and has Projects, the public-beta Claude Code feature where one conversation coordinates many threads. Her cloud session on API latency keeps producing follow-up tasks, so she wants it to continue as a thread. **Move to project** does that for cloud sessions and claude.ai chats on Pro, Max, Ultra, and Team plans that have Projects. A colleague on Enterprise wouldn't have the option.

**Preparing.** The thread will start from a copy containing the session's messages and her attached files. Work that Claude hasn't pushed to the repository isn't part of that copy, so she has Claude push first.

**Moving.** The option isn't at the top level of the session's sidebar menu, so she looks in the **Move** submenu and finds it. No suitable project exists yet. She chooses **Move to project**, types "API latency" as the name, selects **Create**, and confirms. For an existing project she would have picked it from the list.

**Afterward.** The original is now among her archived sessions, where she can delete or unarchive it. The move dialog showed a 14-day notice: the archived original is deleted automatically, no sooner than 14 days after the move, and the thread stays. Some originals escape this deletion, including anything moved before the user first saw that notice. Keeping the session means unarchiving it within 14 days of the move. A moved chat offers no such way out.

**Cleaning up.** If Priya deletes only the archived original, the thread and its files remain. If she deletes the project, or chooses **Delete** in the thread's menu, the archived session usually goes too, and she can delete it from the archive if it lingers.